**Twenty active receivers and twelve switched off**

An organization with 20 working webhook receivers and 12 that are turned off has reached its limit for Claude API organization webhooks, a beta feature. The maximum is 32, and turned-off endpoints are included in the count. Address reuse follows a separate rule that refers only to active ones: no pair of enabled endpoints in the same organization may have an identical `url`. Whether an endpoint is active is recorded in its `state` field, as `enabled` or `disabled`.